A maker of embroidery-pattern software likes how its website keeps the Claude login parameters out of the address bar: the server sends them ahead, and the browser carries only a short reference. The team wants the desktop program, registered as a confidential client, to work the same way.

The website's technique is a pushed authorization request (PAR) in Sign in with Claude, a beta service. The back end posts the values to `auth.claude.com` and gets back a short-lived `request_uri`. A confidential client must include its client assertion, a short-lived JWT from its identity provider, in that request.

The desktop program doesn't hold the assertion, yet an app that waits for the result must start the sign-in on the device. So the program creates and stores `state`, `nonce` and the code verifier locally, puts the authorization values in the authorization URL, and opens that URL in a browser.